A generalist attorney at a craft brewery gets two requests in one morning: a manager wants to dismiss an employee who has been on leave, and marketing wants to use a new beer name. In Claude for Legal, these belong to different plugins.

For the first, `employment-legal` adds hire and termination review with jurisdiction-specific flags, worker classification, a leave tracker covering FMLA/CFRA/PFL/ADA, internal investigations, and policy drafting with state supplements.

For the second, `ip-legal` adds trademark clearance, along with FTO (freedom-to-operate) triage, C&D (cease-and-desist) drafting and triage, DMCA takedown and counter-notice, OSS compliance, IP clause review and portfolio tracking. Both produce drafts for his review, and he remains responsible for the legal positions taken.